A quality assurance tester at an insurer receives a new letter layout from a colleague who typed the fill-in fields from memory. She has to decide what to check before anyone relies on it. The layout is a custom template for the Prior Authorization Review skill in anthropics/healthcare.

The skill's template guide gives two pieces of advice that apply. The first is to keep placeholders exact. A placeholder is a bracketed name that the skill replaces automatically, and the guide says to use exact spelling and brackets, as in:

```
[MEMBER_NAME]
```

She compares every field in the file with the supported names, letter by letter and bracket by bracket. The second piece of advice is to test templates by running a test prior authorization request to verify formatting. She runs one and reads the generated letter.